# Worked example: closing March with /close-month

An owner who keeps the books in QuickBooks and takes payments through PayPal has the Claude for Small Business plugin installed and set up in Claude. At month end she sends this prompt:

```
Close out March for me. Reconcile my QuickBooks transactions against PayPal settlements, flag anything that doesn't match, and write the P&L narrative as a document I can send straight to my accountant.
```

The prompt starts `/close-month`, the plugin's skill for reconciling the books, flagging discrepancies and writing a close packet.

**Reconciliation.** Claude compares what the accounting system recorded with what the payment system recorded, pairing entries by amount and date. Whatever fails to line up goes on a list. Typical entries are missed settlements, missed deposits and fee mismatches.

**Flags.** Next, Claude marks items that need a second look: transactions without a category, likely duplicates, and expenses that lack a receipt.

**Her turn.** Sorting the flags is the owner's job. One flagged item is a charge from Coastline, so she replies, "the Coastline charge is packaging, cost of goods." Claude updates the spreadsheet, and she goes through the other flags the same way.

**The close packet.** Claude finishes with two items. The first is a reconciliation spreadsheet in which every transaction is either matched or flagged. The second is a one-page summary in plain English that she can forward to her accountant.

The packet is material for the accountant to work from. Claude has prepared the reconciliation, and the decision about what to change in the books rests with the owner and her accountant.